A deprecation and migration path should come before any breaking change to the interactive user interface extension of the Model Context Protocol (MCP), and such changes should be documented and happen rarely. Issues filed about the specification or SDK should get responsive triage, while the examples, reference host, SDK and extension specification stay actively maintained. These expectations are success criteria of the MCP Apps Working Group.